# Keeping a database copy unreadable before an upgrade

A team runs a customer-support bot on self-hosted Claude Managed Agents and is preparing to move to release 0.20.0. Their engineer plans to dump the database to an ordinary file as a safety copy, as she does for other internal tools.

That dump would contain all session history in plain text. For this reason, the upgrade procedure encrypts the backup with `age`, an encryption tool, at version 1.4.0 or later. The encryption uses a backup key, which is a pair of files. If the team has no backup key yet, two commands create it:

```bash
age-keygen -o cma-backup.agekey
age-keygen -y cma-backup.agekey > cma-backup.agepub
```

The first command writes the private key to `cma-backup.agekey`. The second derives the public key from it and saves that as `cma-backup.agepub`. The backup command then pipes the `pg_dump` output into `age`, which encrypts it with the public key.